At a property-management firm, Chloe has written the function that fetches maintenance records when her hosted agent asks for them. The records now sit in a Python dict while the agent waits, and she has considered pasting them into an ordinary chat message.

Claude Managed Agents has a dedicated event type for this: `user.custom_tool_result`. She sends it through the Anthropic Python SDK's beta surface with `client.beta.sessions.events.send`. The `custom_tool_use_id` field ties the result to the request, and its value is the ID of the `agent.custom_tool_use` event in which the agent called the tool. The dict goes in as JSON text.

```python
import json

client.beta.sessions.events.send(
    session_id=session.id,
    events=[{
        "type": "user.custom_tool_result",
        "custom_tool_use_id": event_id,
        "content": [{"type": "text", "text": json.dumps(result)}],
    }],
)
```

Chloe sends it after the session pauses with `requires_action`, whose `event_ids` list holds the IDs to answer.